Numbers that are too small let a student just count, and numbers that are too large make a conceptual question into an obstacle course of arithmetic. To avoid both outcomes, the values in a math check should stay where the standard and grade level expect them. Anthropic's `k12-check-for-understanding` skill gives Claude this rule in the item-design part of its `references/math.md` file.